Nobody changed a setting, yet an attestation on the Security posture page ended. This can happen when Anthropic rewords a control's current value, so that it differs from the one the attestation was saved against. A differing check result can have the same effect. The Activity Feed of Anthropic's Compliance API reports such an ending as an `org_security_control_attestation_updated` activity with `action` `lapsed`, possibly some time after the cause. Any of the three attestation values (`completed`, `accepted_risk`, `control_failed`) can appear in `status` as the one that ended.